Linked billing has two gaps in what it can charge to a customer during its beta on the Claude API. One concerns the customer: some Claude organizations can't be billed this way, such as those billed through a cloud marketplace (AWS, Google Cloud, or Azure). The other concerns the endpoint: Message Batches and Claude Managed Agents can't bill a customer. Requests in either group are served by sending them as requests that the developer pays for.